**Two Java clients, one executor, and a shutdown**

Imagine two Anthropic Java SDK clients built with the same `ExecutorService` as their completion executor, the executor that starts async requests and processes responses. When the first client is closed, it shuts that executor down, though the second still depends on it. For this reason an `ExecutorService` given to `completionExecutor` must not be shared, whether with another client or with general application code. Even with a dedicated executor, let async calls complete before closing; a call cut off by the close can fail with `RejectedExecutionException`.